**How does the Compliance API Activity Feed decide which of our linked organizations receive a copy of a parent-level event?**

The rule depends on the kind of activity. A successful sign-in or a sign-out is copied to the organizations the member belongs to. A failed sign-in (`sso_login_failed` or `magic_link_login_failed`) goes to the organizations of the member with that email address. A security setting change such as `org_sso_toggled` goes to every organization that the setting applies to.

Setting changes have one exception. When someone changes the setting from a particular organization's settings page, that organization holds the original activity rather than a copy. Any copy is readable only with a key for the organization that received it; a parent organization key never returns copies.